A week-long trial on a beekeeping advice app showed no change in answer quality, and the developer concluded that losing mismatched reasoning would cost nothing. During the trial he had added only the beta header `thinking-binding-controls-2026-08-01` to his Claude API requests.

That run tested no enforcement. Preserved thinking's prefix check verifies that history before a replayed `thinking` block is unchanged. On a request that gets no error, the header alone records failures as `thinking_mismatch_allowed` and drops nothing. Those records are good for finding edits in production, but they do not measure what enforcement costs.

To measure that, he sets the behavior inside `thinking`:

```json
"block_binding": {"prefix_mismatch_behavior": "drop_block"}
```

The spelling matters: `block_binding.prefix_mismatch_behavior` is the only documented name, and production code should write exactly that.